At the end of every month, a night-shift nurse finds less money left than he expected. His purchases are split among different accounts, so he can't tell what is eating his pay or what he could drop.

The Moneytree plugin for Claude, which brings a user's finances into one place to explore through conversation, lists this use under the heading "Track spending and save". Its Claude marketplace listing says that users can see exactly where their money goes across every account and cut back on what they don't need. The view across every account matters for the nurse, because looking at one account shows only part of his spending. He adds Moneytree to Claude from its marketplace page, asks where his money is going, and decides from the answer which expenses to cut.